# Troubleshooting: Requests That Are Often Misjudged for the MCP Infrastructure Working Group

Each entry describes a mistaken expectation about the Infrastructure Working Group (Infrastructure WG) of the Model Context Protocol (MCP) project and gives the correction.

**"My company runs an MCP server and wants the group to host it."**
The Infrastructure WG handles hosting and publishing for the MCP project, which means websites, documentation hosting, CI/CD, deployment, package publishing access, domains, DNS and certificates. Infrastructure for individuals, companies or third-party MCP deployments is out of scope.

**"A page on an MCP website needs rewriting."**
Hosting a website is in scope, but website content is not. Protocol and SDK design, release decisions and other groups' roadmaps are excluded as well.

**"A contributor cannot open pull requests yet, so access tooling cannot cover them."**
The access and accounts scope explicitly includes such contributors. It covers letting authorized leads of MCP working groups invite contributors to the organization and manage access for their own groups, alongside organization invitations, team membership, permissions and account provisioning in general.

**"The resource we need is new to MCP, so it must be out of scope."**
Supporting resources include compute, storage, credentials and other infrastructure that MCP needs now or adopts later.

**"The group only sets things up."**
Maintenance is part of its scope too: monitoring, upgrades, recovery, ownership changes and the removal of unused resources.